Five customers applying to Anthropic for zero data retention (ZDR) means five user profiles for a Claude Platform vendor, with each customer's requests attributed using its own profile's ID. All five need the value `application`, which is what a profile gets by default. The field holding that value is `access_type`. Go and C# code writes it as `AccessType`, PHP and Java code as `accessType`, and the CLI takes it as the `--access-type` flag.